A regulatory counsel at a broadcaster follows one agency through several channels. She dreads reading the same rule three times in one report, then again the following week.

The `reg-feed-watcher` skill in the regulatory-legal plugin of anthropics/claude-for-legal addresses both problems. It pulls from feed tiers, including free feeds such as the Federal Register API and regulator RSS, and paid feeds if configured. Because the same document may appear in multiple sources, the skill tells Claude to de-duplicate across tiers and to prefer the richest source for the enriched output.

Repeats between runs are handled by a timestamp. After pulling, Claude is told to record the check timestamp, and the next scheduled run pulls from that point forward.